# Walkthrough: three calls arrive in Claude's first response

Take the Python async tool loop from Anthropic's tutorial, which calls the Claude Messages API with `claude-opus-5-6`. It runs `run_tests` in the background and sends the final result later, as a late result. Assume that nothing is running yet and that a response calls `run_tests`, a tool named `lint` that the program doesn't know, and `wait`.

**Step 1, hold limit.** A hold delays the answer to a `wait` call. This response includes other tools, whose first results a hold would postpone, so the limit stays at 0.

**Step 2, late results.** `take_finished(limit)` gathers finished background work. It finds none.

**Step 3, non-wait calls.** A `match call.name` statement routes each one. `run_tests` starts its work and gets `"status": "running"` immediately. `lint` reaches the default case:

```python
case _:
    first_results.append(
        {
            "type": "tool_result",
            "tool_use_id": call.id,
            "content": f"Unknown tool: {call.name}",
            "status": "failed",
        }
    )
```

A `list_packages` call would have received its final result on the spot, running tests or not.

**Step 4, wait calls.** These come after every new call has started, and all wait calls in a response share one answer:

```python
if late_results:
    wait_answer = "A result arrived."
elif running:
    wait_answer = f"No news. The wait ended after {held_seconds} seconds."
else:
    wait_answer = "No call is running."
```

The tests from step 3 are now in `running`, so the answer is "No news. The wait ended after 0 seconds."

**Steps 5 and 6, storage.**

```python
add_response(response.content)
add_results([*first_results, *late_results])
```

The response enters the history only after each call has a result. Had an error struck during a hold, no unanswered call would remain in `messages`.